# Worked Example: Status Lines During Device Classification

The Clinical Trial Protocol skill in Anthropic's `anthropics/healthcare` repository instructs Claude to always tell the user what regulatory research it is doing, using five fixed formats:

| Action | Format |
|---|---|
| Database query | `🔍 Searching [DATABASE] for [terms]...` |
| Document review | `📄 Reviewing [TYPE]: [name/number]...` |
| Regulation lookup | `📋 Checking [CFR REF] for [purpose]...` |
| Results found | `✓ Found [N] results: [summary]` |
| No results | `⚠️ No direct matches. Expanding search to [alternative]...` |

The skill illustrates grouped output with this sample:

```
**Regulatory Database Research**
🔍 Searching Product Classification Database...
✓ Found: Product Code "GEX", Class II, 21 CFR 876.1500
🔍 Searching 510(k) Database for predicates...
✓ Found 12 cleared devices (filtering to top 5)
📄 Reviewing K201234 summary...
```

Output of this kind belongs to the device-specific research, which runs only when the metadata's `intervention_type` is "device". That research does classification first (Step 2A.1) and the pathway decision second (Step 2A.2), and the sample follows the same order.

The first query goes to the Product Classification Database, the FDA resource that the skill uses to determine a device's class and code. Its result line reports three of the fields that Step 2A.1 asks Claude to extract: the product code, the class and the CFR regulation. The step also calls for the official classification device name and, because this device is Class II, its special controls. For understanding the criteria behind a classification, the skill points to 21 CFR 860, and a lookup there would be announced with the 📋 format.